**Keeping a missing claim from becoming the string `null`**

A missing claim should halt a credential exchange, not travel onward as text. In a Claude Code self-hosted environment, a Team and Enterprise public beta, a wrapper script reads session JWT claims with `self-hosted-runner decode-token` and extracts one with `jq`. Under `jq -r`, an absent claim reaches the next step as the literal string `null`. Whenever the extracted value gates an auth decision, the extraction should exit non-zero on absence instead, and that is what `jq -re` does.